**Turning (1092, 637) into (1440, 840)**

A 1920x1080 image becomes 1456x819 on Claude API models other than Claude 4.7 and later. If Claude reports (1092, 637), the original position works out this way in Python:

```python
x_original = 1092 * 1920 / 1456  # 1440.0
y_original = 637 * 1080 / 819    # 840.0
```

A reported x of 1460 would be clamped to 1456 first. Dividing y by 840, the height after Claude pads to a multiple of 28, would place the point too high, and padding the upload by hand is also a mistake. The general rule is `x_original = x * original_width / resized_width`.